**I'm building a model picker for our app. What information comes back for each model when I list them?**

The Claude API's List Models endpoint (`GET /v1/models`) returns a `data` array, and every element is a ModelInfo object describing one model. For a picker, `display_name` is the human-readable name to show and `id` is the unique model identifier to store. The `type` field is always `"model"`. You also get `capabilities`, an object of feature support details that may be null, so handle that case. The remaining fields cover dates and status (`created_at`, `deprecated_at`, `retires_at`, `lifecycle`), the model line (`line`), and token limits (`max_input_tokens`, `max_tokens`).